**Our client code rejects any Claude Messages API payload over 32 MB before sending. Still the right cap?**

That number is out of date for the first-party Claude API. On October 28, 2026, Anthropic raised the maximum request size from 32 MB to 128 MB. The increase applies to two APIs: the Messages API and the Token Counting API. You can therefore lift your client-side check to 128 MB for both kinds of call.

Keep the platform condition in mind. The increase was announced for the first-party Claude API, so if the same client also reaches Claude through a cloud provider's platform, check that platform's request size limit before changing the check for those routes.